To make users enter a cost code whenever they start a new Claude project on the web, an owner marks the tag as required. Projects that already exist are left alone by this rule, and spend in a project with no value for the tag shows as "No tag value" in the spend report. The rule is called a required tag, set with the "Required" toggle, and it belongs to project tags, available in beta on Claude Enterprise plans. Its reach is limited to new projects created on the web.